An organization's earlier invite link stops being valid when the link is regenerated, and the Compliance API activity feed logs that event as `org_invite_link_regenerated`. Generating an invite link is logged as `org_invite_link_generated`. Disabling it is logged as `org_invite_link_disabled`. To find regenerations, filter the endpoint on that type:

```
GET /v1/compliance/activities?activity_types[]=org_invite_link_regenerated
```